**Q: With the Zoom Video SDK for Linux, the callback for someone joining hands me a single user, and I subscribe to that person's video, correct?**

Not quite: `onUserJoin` receives a list of users. Its parameters are an `IZoomVideoSDKUserHelper*` and an `IVideoSDKVector<IZoomVideoSDKUser*>*` named `userList`. The Zoom plugin's video-sdk/linux skill (anthropics/knowledge-work-plugins) walks that list with `GetCount()` and `GetItem(i)` and subscribes to each user's video pipe at 720P:

```cpp
virtual void onUserJoin(IZoomVideoSDKUserHelper* pUserHelper,
                       IVideoSDKVector<IZoomVideoSDKUser*>* userList) override {
    int count = userList->GetCount();
    for (int i = 0; i < count; i++) {
        IZoomVideoSDKUser* user = userList->GetItem(i);
        // Subscribe to user's video
        user->GetVideoPipe()->subscribe(ZoomVideoSDKResolution_720P, videoDelegate);
    }
}
```

The callback belongs to your `IZoomVideoSDKDelegate` class. The second argument to `subscribe`, `videoDelegate`, is the object that receives the raw video frames; the skill's capture example passes a class derived from `IZoomVideoSDKRawDataPipeDelegate` there.